**Q: What happens to my open event stream if a Managed Agents session gets deleted while I'm listening? Should I keep waiting in case something else shows up?**

Stop waiting. When a Managed Agents session (beta) has been deleted, a `session.deleted` event is emitted. It terminates any active event stream, and no further events will be emitted for that session. The event itself is small: `type`, `id`, and a `processed_at` timestamp recording when the session was deleted. Treat it as the last thing your listener will get for that session. Keep it distinct from `session.status_terminated`, a separate event which indicates that the session terminated due to an error or completion.